**Q: My Compliance Access Key literally has "settings" in its scope name, and the effective organization settings call is still forbidden. How?**

That scope is probably `read:compliance_org_settings`, which has been retired. The Compliance API's effective organization settings endpoint checks for `read:compliance_org_data`, and any key lacking it receives 403 Forbidden. A key whose only scope is the retired one falls in that group, despite the promising name.

The remedy is a new key: create a Compliance Access Key with `read:compliance_org_data` and put it in the `x-api-key` header in place of the old one. Check the key type as well, because a call to this endpoint authenticated with an Admin API key (`sk-ant-admin01-...`) also returns 403 Forbidden.